**Two projects, one a quick email rewriter and one a lengthy multi-step agent. Same Claude product for both?**

They fit different products. For the email rewriter, where one request gets one answer, use the Messages API. It is direct access to Claude models, and it is best for single-turn responses and for cases where you want low-level control. For the lengthy agent, use Claude Managed Agents, a prebuilt agent harness that runs on managed infrastructure and is best for complex, long-running agents. As a rule of thumb on Claude Platform, single-turn work or a need for fine-grained control points to the Messages API, while complexity and long duration point to Claude Managed Agents.